**Three patterns for choosing async per call**

Async tools on the Claude Messages API put no marker in a tool's definition, so the application chooses for each call whether to send a running result (`status: "running"`). Three example patterns:

1. Answer every call of a slow tool with a running result.
2. Send a running result only if the tool hasn't finished after a few seconds.
3. Let Claude choose through a tool input that the application defines itself, such as `run_in_background`.